After a merger, an airline's flight disruption assistant may move to whichever cloud the new parent company picks. Its developer must report whether live internet lookups survive the move.

They do. The web search tool is stable on the Claude API, Claude Platform on AWS, Claude Models on Google Cloud (Anthropic managed and Google managed alike) and Microsoft Foundry. What varies is the version. Claude Models on Google Cloud (Google managed) offers only the basic tool, `web_search_20250305`, without dynamic filtering, the feature in which Claude runs code to filter results before they enter the context window. Microsoft Foundry is listed with that same limit, although Foundry deployments hosted on Anthropic do support dynamic filtering. If the assistant must run unchanged on all five platforms, the basic version is the one to specify:

```json
{"type": "web_search_20250305", "name": "web_search"}
```